On Kubernetes, the kubelet restarts a self-hosted Claude Managed Agents server pod if its probes wait too long, and a connection limit can cause that wait. Health probes share the limit with event streams and worker polls. When every slot on the listen address `server.addr` is taken, each new connection waits for another to close, or for its own client to give up. That limit is `server.max_connections`, set through `CMA_SERVER__MAX_CONNECTIONS` or the settings file. It is off at its default of `0`.